**Design review checklist for a multi-team agent**

This checklist draws on Anthropic's guidance in "Building agents: When to fold subagents into your main agent loop" (October 22, 2026). It suits a review of an agent that is moving from specialist subagents toward a single loop, in which one model works in one context window.

- **Ownership is split as Anthropic describes.** One small central team holds the system prompt and end-to-end quality and vets skills, tools and evals before they ship. Other teams own skills and tools in place of agents.
- **Tools do tool-shaped jobs.** MCP tools fit actions, live reads from a system, and results in a fixed shape.
- **The tool count is controlled.** Tools are grouped by user intent, not one per API. Anthropic says tool choice tends to degrade once the system prompt exceeds 30-50 tool definitions, and it recommends tool search with deferred loading.
- **Hard preconditions are limited and live in tools.** A tool that depends on another step's output checks for it and returns an instruction the model can act on.
- **Permissions are checked per tool.** Each tool checks what the calling user may see or do and returns a plain refusal the model can read. A separate agent per permission level is then unnecessary.
- **Occasional reference material has the right home.** Policies, metric definitions and product specs sit behind a search or lookup tool or in reference files inside a skill. Code does not retrieve them and paste them into prompts.
- **Remaining subagent calls are accounted for.** A subagent called as a tool still has its own prompt, context, owner team and evals. According to Anthropic, each such call hands back a lossy summary and runs a nested model loop that adds latency.